**Headless 360's four tools in the Small Business plugin**

Headless 360 provides the four tools through which Anthropic's Small Business plugin reaches Salesforce: `discover`, `describe`, `dispatch_readonly` and `dispatch`. Salesforce's standard objects and fields are reached through these and are never tools of their own. The plugin's `crm-of-record.md` warns that `describe` describes operations, not objects. A picklist such as the values of the lead `Status` field therefore comes from an object-describe operation, which the skill finds with `discover`, describes, and then runs with `dispatch_readonly`.